**Planning my database schema now. Can I save the Managed Agents webhook payload as my record of the session's state?**

The payload won't hold enough for that. Managed Agents webhook payloads are thin: they contain the event type and resource IDs only. Treat a delivery as a signal that something changed, then fetch the resource to learn its current state and store what comes back.

In Python, with `event` being the verified event that `client.beta.webhooks.unwrap()` returned:

```python
data = event.data
if data.type == "session.status_idled":
    session = client.beta.sessions.retrieve(data.session_id)
```

The retrieved `session` is what belongs in your table. Read the ID from the field named for the resource, such as `data.session_id`, because `data.id` is deprecated.